**Q: My prompt was clear and Claude had everything it needed, yet the result in Claude Code was still wrong. How do I decide between switching models and turning up effort?**

Ask whether Claude did not try hard enough or did not know enough. That is the diagnostic question Lydia Hallie of the Claude Code team offers in her July 7, 2026 article for cases where the context was already clear. Not trying hard enough points to a higher effort level, the setting for how much work Claude does. Not knowing enough points to a larger model.

Hallie presents the heuristic as a way to pick a starting point, not as a hard rule. She also says that most of the time you shouldn't be thinking about either setting: start with the defaults and adjust when a result misses the mark.